**The memory store `id` field**

`id` is the unique ID of a memory store in the response of List Memory Stores (Amazon Bedrock), a beta Claude API endpoint. It is the value used to attach the store to a session. Every ID starts with `memstore_`, may continue with `local_`, and ends with 24 letters or digits, as in `memstore_01Wf3kQ8tZxB2mVr7HcJ4aNd`.

```
^memstore_(local_)?[0-9A-Za-z]{24}$
```